Claude, in the Claude app, can search online for current travel information and generate a spreadsheet file from what it finds. The file can contain conditional formatting (cell styling that depends on the values), formulas and embedded images. Claude handles the research and the spreadsheet design simultaneously. Users who have a Web Search toggle in the chat bar turn it on before starting, while in the new Claude experience there is no toggle and Claude searches the web when that helps.